**Does each Claude option on Google Cloud come with its own SDK, or is one library enough?**

One library per language covers both. Claude Models on Google Cloud (Anthropic managed) and Claude Models on Google Cloud (Google managed) both work through the Anthropic SDK for whatever language you write in. What changes is the client you use from that SDK.

The naming follows one rule in every SDK. If the client name has `GoogleCloud` in it, as `AnthropicGoogleCloud` does, it talks to the Anthropic managed offering. If it has `Vertex` in it, as `AnthropicVertex` does, it talks to the Google managed offering. Go spells both words entirely in lowercase, so a case-sensitive search of Go code needs `googlecloud` and `vertex`.